Whether an organization's activities are being recorded for the Compliance API can be read from its effective settings as `compliance_api_logging_enabled`, which matches the admin setting "Compliance API" and is left out on plans that lack the Compliance API. Use of a customer-managed encryption key (CMEK), the admin setting "Encryption keys", is reported for Claude Enterprise organizations as `cmek_enabled`. The on or off state of the frontier services data use setting appears as `frontier_data_use_enabled`.